Six months after setup, Rahul's legal team at a shipping company has changed its view on what deserves an alert. He also sees a plugin update coming and fears repeating the whole setup.

The `regulatory-legal` plugin in Anthropic's claude-for-legal repository keeps his practice profile and configuration in one file:

```
~/.claude/plugins/config/claude-for-legal/regulatory-legal/CLAUDE.md
```

That file survives plugin updates, so setup has to run only once and the update won't cost him his settings.

The profile isn't static, either; it improves with use. Skills tell Rahul when an output relied on a default that he should tune. To capture the team's new view he has three routes: re-run setup, edit the file directly, or tell a skill to record a new position.